A rail-maintenance contractor must tighten how Claude behaves around Slack guests in forty depot channels. The developer can loop over the channels or make one change higher up, and wants to know what each route does to work that Claude has under way.

In the Claude Tag API (beta, Claude Enterprise organizations only), the setting is `guest_policy`, and the level matters.

**Per channel.** A change can end that channel's running sessions, even when Set Up Slack Channel makes it. The sessions end in the background, and the response doesn't wait, so a successful response doesn't show that they have finished ending.

**Per workspace.** A change through Update Slack Workspace ends no session right away. In a channel that inherits the policy, a session can still end when it next receives a message.

Either route can interrupt a session, so depot staff should be warned in both cases.